Business teams and data teams that want answers and insights they can "trust, validate, and act on" are the audience named in one Claude marketplace listing. By that listing's own account, the product handles routine, everyday questions about data as well as high-level strategic analyses, and the goal is for everyone to be able to use data to drive the business forward. These claims describe Spotter by ThoughtSpot, which appears in the marketplace under the plugin name ThoughtSpot Spotter.